# How to handle Claude apps gateway failures that appear only after time passes

Some Claude apps gateway problems pass a quick test because they depend on an expiry or a timeout. Check these four.

1. **Keep sessions renewable.** If sessions stopped renewing silently after you set `oidc.scopes` in `gateway.yaml`, your override dropped `offline_access`, which the default list includes. Restore it if your identity provider supports it.

2. **Renew Google tokens early.** For an upstream (model provider) whose Google credentials file has type `external_account`, watch for a warning containing `Google issued an access token that expires in <N>s`. Traffic continues until that moment and then fails, unless the token that `credential_source` points to has been renewed. If a process writes that token to a file, schedule each new write more than five minutes before the old token expires.

3. **Recognize long thinking on upstreams other than `provider: anthropic`.** The proxy in front of the gateway shows one or two requests open for about 12.5 minutes each, then a run of `504` errors. The stream delivered its first response event and afterward carried only keepalive pings, so Claude Code ended it.

4. **Recognize long thinking on `provider: anthropic`.** Here the one or two requests stay open for about 20 minutes each, and `502` or `504` errors follow. After ending the ping-only stream, Claude Code re-sent the request without streaming, and every reply took longer than the gateway's `timeouts.upstream_ttfb_ms` wait or the proxy's timeout.

For steps 3 and 4, raise `CLAUDE_STREAM_IDLE_TIMEOUT_MS` for your developers.